Deploying with settings picked by an argument, writing docs from a template, and chaining build steps each map to a Claude Code plugin command design. Deployment reads a file selected by `$1`, the first argument:

```markdown
Load configuration: @${CLAUDE_PLUGIN_ROOT}/config/$1-deploy.json
```

Documentation follows the structure of `@${CLAUDE_PLUGIN_ROOT}/templates/docs.md`. The build workflow executes `build.sh`, `test.sh` and `package.sh` from `${CLAUDE_PLUGIN_ROOT}/scripts/` inline, then has Claude report status. The plugin-dev plugin's command-development skill names these the configuration-based, template-based and multi-script patterns, and points to `references/plugin-features-reference.md` for more detail.